**Onboarding an `analytics` namespace beside an existing federated workload**

Pods in `analytics` need the Claude API, and the cluster already has a Workload Identity Federation rule serving a different namespace. The recommended step is to create two new resources: an Anthropic service account for `analytics` and a federation rule that targets it. Broadening the existing rule to span both namespaces is the approach to avoid. The principle behind this is that each rule keeps the tightest scope its use case allows, expressed in the rule's `match` block.